A person who wants to speak to Claude or dictate to it from a phone can do so on either iOS or Android. Voice mode and dictation are features of the Claude Mobile Apps, which also provide widgets and shortcuts. A Claude Enterprise administrator asked about mobile access can direct members to install the app for their platform.